A dropped connection once could make an artifact publish fail or leave a duplicate version, in the case where the publish had already reached claude.ai. Separately, removing one field from an artifact's database document meant rewriting the entire document. Both were improved in one release: such a publish now gets re-sent safely, and an update can remove just the one field. The release was Claude Code 2.1.273.